The CoCounsel Legal plugin for Claude is suited to questions about what U.S. legal authority says. Its README gives these examples: how courts have ruled on an issue, what authority supports or challenges a position, the elements or defenses of a claim, and the governing standard for an issue in a particular jurisdiction. It also lists how a statute, regulation or doctrine is being interpreted and applied, and the arguments on both sides of an unsettled question.